In the server values file of self-hosted Claude Managed Agents, `earlierNames` decides whether Kubernetes objects keep the names that older installs gave them. It concerns deployments first installed at release 0.15.0 or earlier, when the name `cma-onprem` stood where later releases have `cma-server`.

```yaml
earlierNames: true
```

With this value, the objects hold on to their earlier names through each upgrade that follows. Two names fall outside the setting's reach: the `cma-server` namespace and the `cma-server-image` image.